**Handover note for the next Admin of our Linked billing app**

You're inheriting the app that lets customers link their organizations so that Anthropic charges them for the Claude API requests we bill to them. Linked billing belongs to Claude Platform OAuth, a beta whose behavior can change and that might not suit production use. Our organization isn't invoiced for API usage, so Anthropic's reviews apply to us.

*Where things are.* In the Claude Console, the **Appearance** tab holds the name, logo, and homepage. Redirect URIs are on **Settings**.

*Look at the status first.* When it reads **Active**, **Save changes** on a name, homepage, or redirect URI edit opens a dialog box while nothing has been saved yet, and **Save and send** commits the edit and starts a review. Uploading or removing a logo opens its own dialog, with **Send to review**. Cancel there and the old logo remains.

That pause is absent when the status is **Testing**, **In review**, or **Not approved**, even for a live app whose change is being reviewed. Edits save with no confirmation, the status stays the same, and a logo is saved as soon as you upload or remove it. During a review, your edited version replaces the one Anthropic was examining.

*Edits that skip review.* Permissions and client authentication can be changed on the live app without triggering one. Only the name, logo, homepage, and redirect URIs do that.

*Who hears back.* Anthropic usually emails the outcome of a live-app change to whoever saved it, and the outcome of the publishing review to whoever published. If a colleague saves an edit before going on leave, the email will probably reach them and not you.